A travel-planning agent built on the Claude API might think, look up flights, think about the results, look up hotels, and only then answer. Those steps take several requests but form one assistant turn. A developer who wants Claude to aim at one target across that whole sequence needs a feature whose scope is the turn, and `max_tokens` doesn't qualify, since it applies request by request. The feature to use is a task budget.